Suppose you want the `o` key to choose the highlighted message in Claude Code's rewind menu while every other list keeps its current keys. Run `/keybindings` to open `~/.claude/keybindings.json` and add the following:

```json
{"bindings": [{"context": "MessageSelector", "bindings": {"o": "select:accept"}}]}
```

The picking is done by the Select action `select:accept`, and the change stays limited to that one list because the block's context is `MessageSelector`.